# How to ship a new release of a Claude Code plugin from your own marketplace

These steps apply to a Claude Code plugin listed in your own marketplace, meaning a `.claude-plugin/marketplace.json` catalog in a git repository, when the plugin's `plugin.json` sets `version`.

**1. Leave `name` alone.** Each user's install is recorded under the plugin's name, so changing it on a published plugin takes the plugin away from everyone who has it. If the label should read differently in this release, edit `displayName`.

**2. Increment `version` in `plugin.json`.**

```json
{
  "name": "deploy-helper",
  "displayName": "Deploy Helper",
  "version": "1.5.0"
}
```

**3. Push.** The new version reaches users who have auto-update on for your marketplace, which is off by default, and users who request it from their shell:

```bash
claude plugin update deploy-helper@your-marketplace
```

**4. Tag the release.** From the plugin directory, run:

```bash
claude plugin tag --push
```

The command builds the tag name from the pattern `{name}--v{version}`, so this release becomes `deploy-helper--v1.5.0`. The `--push` flag sends the tag to `origin`.

Tagging every release matters if you want Claude Code v2.1.323 or later to fall back to an older release for users whose Claude Code version is outside the newest release's `engines` range, the range of Claude Code versions it supports. For `github`, `url`, `git-subdir`, and relative-path sources, Claude Code finds older releases through tags pushed to the repository that hosts the plugin. A past release that never got a tag can still receive one: check out its commit first, then create and push the tag.